**Worked Example: Mapping a Sub Account Tool to Zoom `:master` Scopes**

A developer is planning a Zoom tool that runs recurring broadcast events for sub accounts. Each task must be matched to a classic OAuth scope, a named permission with a list of associated APIs. The matches come from the classic-scopes reference in the Zoom plugin of anthropics/knowledge-work-plugins.

**Task 1: schedule and run meetings for a sub account's users.** The match is `meeting:master`, whose purpose is viewing and managing a sub account's user meetings. The tool uses Create a meeting, then Create a meeting's invite links and Get meeting invitation. During and after the event it can draw on Use in-meeting controls, Update meeting status and List past meeting instances. Getting, listing, updating and deleting meetings, and getting a meeting's token, fall under the same scope.

**Task 2: stream the event.** No further scope is needed, because `meeting:master` lists Get livestream details, Update a livestream and Update livestream status.

**Task 3: reuse a good setup.** `meeting:master` again covers the work, through Create a meeting template from an existing meeting and List meeting templates.

**Task 4: create a marketplace app for the sub account.** This task moves to the Marketplace category. `marketplace_app:master` is for viewing and managing sub accounts' marketplace app info, and Create apps is its only associated API.

**Result.** Two scopes cover the four tasks:

```
meeting:master
marketplace_app:master
```

The shared `:master` suffix says little about size. One scope spans meetings, livestreams and templates, while the other lists one API.